An agency account lead shares a results view with a client that runs across five tabs, uses orange for one thing here and another there, and refreshes every panel on the same schedule.

Three dashboard rules in the performance-report skill of Anthropic's marketing plugin (`/performance-report`) apply to it. Color coding should be consistent: green means on track, yellow means at risk and red means off track. The dashboard should fit on one page or screen, with detail moved to an appendix. The update cadence should match the decision cadence, and the skill's examples are real-time for paid and weekly for content.

Applied here, the account lead condenses the five tabs to a single screen, shifts the supporting tables into an appendix, replaces the orange with the three standard colors, and refreshes paid advertising figures more often than content figures.